The Qodo plugin for Claude Code requires a Qodo API key. The key has to be configured in this file:

```
~/.qodo/config.json
```

Users can obtain a key at app.qodo.ai. The plugin connects to Qodo's AI-powered code quality platform to retrieve coding rules and to resolve pull request review feedback.